**Products that Claude Enterprise project tags don't cover**

Project tags in Claude Enterprise group most project spend by codes such as a charge code or client-matter number, but some products aren't covered. Anthropic's November 6, 2026 beta announcement names Claude Code on the web, Claude in Slack, Claude in Chrome, and the Claude API. The list is introduced with "including", so those four are not presented as the complete set.